For a monthly inventory, an operations analyst named Wen wants a table of the buckets connected to his Anthropic organization. Before choosing columns he needs to know which fields come back and which may be blank.

Every item in `items` from the `anthropic_beta_external_storages` data source (Anthropic Terraform provider, public beta) has eight read-only attributes: `id`, `display_name`, `created_at`, `updated_at`, `provider_config`, `setup_template_version`, `status` and `user_profile_id`. The `display_name` is a human-friendly name and is null if none was set. The `user_profile_id` is the user profile that the External Storage is bound to, or null.

```hcl
output "names" {
  value = {
    for s in data.anthropic_beta_external_storages.all.items :
    s.id => s.display_name
  }
}
```

Wen keys his table on `id` because `display_name` may be null for some rows.